After twenty years as a freight broker, Hollis knows exactly why the usual fixes for his industry's scheduling problem fail, but he has never written a line of code. Anthropic's Founder's Playbook for AI-native startups says agentic AI now makes it possible for founders like him to use their domain expertise to build products that solve sophisticated problems. The playbook recommends using Claude to capture, organize and refine what the founder knows, which puts that expertise somewhere the product can reach. Through extended conversations, projects and memory in Claude, a founder can share industry jargon, regulatory gotchas, edge cases, frustrations, and the reasons why obvious answers don't work. The result, according to the playbook, is a structured, searchable context holding that knowledge.